**Building a timeline view for Managed Agents sessions. Which fields let me tell advisor traffic apart from ordinary subagent traffic?**

Match on the reserved name `anthropic.advisor`, which appears in two fields. In Claude Managed Agents (beta), thread lifecycle events such as `session.thread_created` and `session.thread_status_running` carry it in `agent_name`. The `agent.thread_message_received` event that brings the advice to the primary thread carries it in `from_agent_name`. Do not expect an outgoing step in your timeline. A coordinator's task to a subagent shows up as `agent.thread_message_sent`, but an advisor consultation emits no such event, and it emits no `agent.tool_use` either. A filter built on those two event types would miss every consultation.